With AWS credentials already exported as `AWS_ACCESS_KEY_ID`, `AWS_SECRET_ACCESS_KEY`, and `AWS_SESSION_TOKEN`, cURL alone can get a reply from Claude on Amazon Bedrock (`bedrock-runtime`). The `--aws-sigv4` option signs the call, `-u` carries the key pair, and the `x-amz-security-token` header carries the session token. The body sets `anthropic_version` to `bedrock-2023-05-31`, while the model appears in the URL.

```bash
curl https://bedrock-runtime.us-west-2.amazonaws.com/model/global.anthropic.claude-opus-5-6/invoke \
  -H "content-type: application/json" \
  -H "x-amz-security-token: $AWS_SESSION_TOKEN" \
  -u "$AWS_ACCESS_KEY_ID:$AWS_SECRET_ACCESS_KEY" \
  --aws-sigv4 "aws:amz:us-west-2:bedrock" \
  -d '{"anthropic_version": "bedrock-2023-05-31", "max_tokens": 1024, "messages": [{"role": "user", "content": "Hello, world"}]}'
```

A request to this `/invoke` path is a call to the InvokeModel API.